Creating a fresh token is wasted effort for three messages from the tunnel client of an MCP tunnel in Claude Enterprise. One of them asks you to review every restriction your organization has in place, and that one is `HTTP 403 Forbidden`. The remaining two ask for nothing beyond patience while the tunnel client retries: they are `authentication service unavailable` and `HTTP 503 Service Unavailable`.